**Handoff checklist: picking up someone else's eval hill-climb**

A colleague has left partway through a `/claude-api hillclimb` run, the loop that scores a Claude-powered app on a fixed eval, changes the codebase and scores it again. Such loops last many rounds and may cross sessions, so their state lives on disk to survive interruption and preserve the history. Look first in `.claude/hillclimb/<flow-name>/`, the usual default, though the directory may sit elsewhere in the repo.

**Get the story.** Open `narrative.md`. It is a running executive summary written by the model and rewritten after every round.

**Learn the metrics.** `metrics.md` is a free-text markdown rubric explaining what each metric means. The full viewer renders it.

**Find the loop's position and rules.** `_state.json` holds the loop state and the report config. Check `approve_each_round` before continuing. Under the default arrangement Claude applies each change and a person reviews the result. Under the alternative, each round's diff waits for a yes or no before running, which is recommended for customer-facing copy, for legal, medical or regulated content, and for anything the user said a human must own.

**See what was tried.** Every round has a directory: `v1/`, `v2/` and onward. Read `change.md` for the analyzer's explanation of what changed and why, then `change.patch` for the diff that was really applied. The round's `results.jsonl`, `summary.json` and `traces/<id>_rep<k>.json` sit beside them.

**See which cases moved.** `trajectory/scores.tsv` lays out one column per round, holding the per-case mean of the primary metric. It is a derived file, produced by either the full or the lite report builder.